**Q: I assumed only admins could open the Claude Tag Configure page. My teammate says she got in, though. Who's right?**

A: Your teammate is. Any full member of a channel who is signed in to your organization's Claude account can open that channel's Configure page, which is where Claude Tag features such as connections, memory, channel instructions, untagged replies and routines are shown and managed. It opens from the Configure link under any Claude reply. Opening the page and editing it are separate matters, however. What a person can change there depends on how the organization has set it up, so being able to view the page doesn't guarantee that you can edit everything on it.